# Worked example: one rename and one removal in a Claude Code marketplace

A team runs a Claude Code plugin marketplace named `your-marketplace`. It must rename `formatter` to `code-formatter` and drop `legacy-linter` from the catalog. Both changes call for a top-level `renames` map in `marketplace.json`; without one, existing users get `Plugin "<name>" not found in marketplace`.

```json
{
  "name": "your-marketplace",
  "owner": { "name": "Your Org" },
  "plugins": [
    { "name": "code-formatter", "source": "./plugins/code-formatter" }
  ],
  "renames": {
    "formatter": "code-formatter",
    "legacy-linter": null
  }
}
```

Before pushing, the maintainer runs `claude plugin validate .` in a shell. Both chains are acceptable: one ends at a name listed in `plugins`, the other at `null`. A cycle or any other endpoint would produce `renames.<name>: chain does not resolve`.

After the push, outcomes depend on what each user had enabled:

- **`formatter` in user, project, or local settings.** The plugin loads as `code-formatter`. Claude Code rewrites the key in `enabledPlugins` and `pluginConfigs` in those scopes, and `claude plugin list` and the `/plugin` details show `Renamed to "code-formatter" in the "your-marketplace" marketplace` once.
- **`formatter` in managed settings.** It loads under the new name too, but Claude Code can't rewrite managed settings. The notice repeats until an admin updates `enabledPlugins` there.
- **`legacy-linter`.** The old key is dropped from the user, project, and local scopes, and the user sees `Removed from the "your-marketplace" marketplace`.

One user reports `Plugin "<name>" not cached at <path>` for the renamed plugin. The maintainer tells them to run `/reload-plugins` in a Claude Code session.

Both map entries stay in the file after migration finishes. A later rename would get an additional entry, with the first left unedited, since Claude Code walks the chain starting from the oldest name.